`platformOverrides` can be the only place where a `stdio` entry of `managedMcpServers` gets its `command` in Claude Desktop on 3P. The MCP server then runs only on operating systems that have a `command`, and elsewhere its `toolPolicy` does not apply. On those other systems it still counts as a managed server, so Claude Code drops MCP servers that users add, and no other entry can use its name. Older versions, and some later ones, drop a local entry with no `command` of its own. This example runs on macOS only:

```json
{
  "name": "mac-only-tools",
  "transport": "stdio",
  "platformOverrides": {
    "darwin": { "command": "/usr/local/bin/example-mcp" }
  }
}
```